**Q: Newer Opus means fast mode, right? So anything after Claude Opus 4.6 should take it on my self-hosted Claude Managed Agents server?**

Version order isn't the rule. Claude Opus 4.8 is refused by your server, just as the Claude API refuses fast mode for it. Claude Opus 4.6 is a special case of its own: it accepts `speed` set to `"fast"` but runs at standard speed.

With the `anthropic` provider, or with a model gateway that uses the `anthropic-messages` format, the server accepts fast mode by default for these models:

- Claude Fable 5.2
- Claude Opus 5.5
- Claude Opus 5

Those defaults don't carry over to other providers or gateway formats, which have their own fast mode rules.